**Models listed in `fallbacks` on an async request**

`fallbacks`, used for server-side fallback in the Claude Messages API, has an extra requirement once a request contains the wait tool, a running result, or a late result, which are the parts of async tool use. Every model in the list must support async tools, and otherwise the request returns a 400 error. Fallback handled in your own code isn't exempt: a model that you fall back to on the client side needs that support too.